**The five types of filesystem hook**

Filesystem hooks, defined in `settings.json` and loaded by the Claude Agent SDK when `settingSources` includes the relevant source, come in five types:

- `"command"` runs a shell script.
- `"http"` sends a POST to an endpoint.
- `"mcp_tool"` calls a tool on a connected MCP server.
- `"prompt"` has an LLM evaluate a prompt.
- `"agent"` spawns a verifier agent.

These are the same hooks used in interactive Claude Code sessions.